**Listing every query and mutation Linear offers**

One request is enough to enumerate all top-level queries and mutations in Linear's GraphQL API. It asks for names and descriptions on the query side and for names on the mutation side:

```graphql
{ __schema { queryType { fields { name description } } mutationType { fields { name } } } }
```

This is schema introspection through `__schema`, a way of having the API describe itself, and it appears in the Linear reference of the `linear-api` skill in Anthropic's claude-tag-plugins repository.